Home buyers using a property-valuation site wait while Claude Sonnet 5.6 reasons about comparable sales. The developer tried prompting the model to print lines like "STEP: checking recent sales" and then stripping them from the report, which is fragile.

Thinking titles are built for this. They are short titles that say what the model is working on, and Claude Sonnet 5.6 can stream them, so the page can show progress during the wait. The setting is:

```text
display: "titles"
```

The feature is in beta on Claude 4 and later models. Titles take the place of the thinking summary, so the site gets short labels instead of the summary that `display: "summarized"` provides. If a part of the valuation page depends on the summary text, it needs rethinking before the switch.